**How can I tell whether caching is working on my Claude calls?**

Look at the usage field in the response. With prompt caching, two values there show what happened:

- `cache_creation_input_tokens` appears on the first request with cacheable content and shows how many tokens Claude wrote to the cache.
- `cache_read_input_tokens` appears instead on subsequent requests with identical content, when Claude reads from the cache.

A simple test is to send the same request twice in quick succession and compare the two usage fields. Some requests show both values, which happens when they mix cached and new content. If a repeat request shows a write where you expected a read, check whether the cached content changed, because one different character invalidates the entry.